On Java tasks in JetBrains's evaluations, fetching outside resources almost never helps, yet Opus 4.8 kept trying to do it, according to Vladislav Tankov, the company's CTO. A second model made no such attempts and stayed with the code it already had. The same model reached solutions in roughly 22% fewer steps than Opus 4.8. In the interview Anthropic published in August 2026, Tankov identified it as Claude Fable 5.